**Push notifications that skip the big jobs**

A solar installer's app is built around incoming HTTP callbacks. Its agent sizes rooftop systems for a whole neighborhood in a background job, and the developer keeps hunting for the subscription that would push that job's progress to him.

He won't find one. The job is a workflow run in Claude Managed Agents (beta), one execution of a program that the agent wrote to run many agents, and run events such as `workflow_run.created` and `workflow_run.status_ended` don't trigger webhooks. Two routes deliver them:

- Read the session's event stream, which is the primary thread's stream, for live progress.
- List the session's events, which returns the run events too and suits a periodic check.

The run's agents work in their own session threads, and status events from those threads arrive on the same session stream. One reader can therefore follow the run and its threads' statuses.